Two questions come up about how Claude requests are screened under the beta Enterprise Frontier Safeguards (EFS) offering. Can a customer contribute a custom classifier? No. Does someone read prompts and responses while the traffic is being checked? Also no, because the check is done by automated systems and involves no person viewing the content. The system responsible is Anthropic's automated safety monitoring.